`"mantle"` is the `allowedProviders` value for the Amazon Bedrock Mantle endpoint, separate from `"bedrock"`, the value for Amazon Bedrock. `allowedProviders` is the managed setting, in Claude Code v2.1.285 or later, that lists the services a machine may reach Claude through. A session that runs Mantle alongside the Invoke API uses both providers, so the two values have to be listed together for it:

```json
{
  "allowedProviders": ["bedrock", "mantle"]
}
```